Spend limits on usage-based Claude Enterprise plans can be set at three levels: for the organization, for groups, or for individual members. Administrators set them after confirming that each user who needs Claude Code has a seat type that includes it. If no spend limit is set at any level, spend isn't capped.